Pinned to Claude Sonnet 4.6 on Amazon Bedrock's `bedrock-runtime` endpoint, a genealogy research app gains a new status strip that reports what Claude is working on. In staging, the call comes back with a 400 error about the beta header.

The strip relies on thinking titles, short lines streamed on the Messages API while Claude thinks. On `bedrock-runtime`, Claude Opus 4.6, Claude Opus 4.5, Claude Sonnet 4.6, and Claude Haiku 4.5 have beta support, but with a caveat: Claude 4.6 and earlier models might reject the `thinking-display-titles-2026-12-01` header with a 400 error.

When that happens, the developer omits the header and switches `thinking.display` to a value other than `"titles"`. Both changes are needed, because `"titles"` without the header also returns a 400 error. Newer models on the endpoint, such as Claude Sonnet 5 or Claude Opus 4.7, are listed without this caveat.